**`is_error: true` after an `auto` denial in Claude Managed Agents**

`is_error: true` marks the tool result an agent receives when the server, evaluating calls under the `auto` permission policy, rates a call as high-risk and denies it. The result's text follows this pattern:

```
Permission to use {tool_name} has been denied.
```

The tool itself never executes. The denial ends only that call: the Claude Managed Agents session keeps running after the agent gets the error result.